A developer at an investment research firm pipes earnings presentations through PyPDF, a Python package that pulls text out of PDF files, and feeds the output to a model. Questions about trends shown in the graphs get weak answers.

The pipeline is the likely cause. Slide decks are heavy on charts and graphs, so extracting only their text is often a poor choice: the model struggles to access the information it actually needs. Claude's PDF support is a good replacement, because it processes a PDF with both extracted text and vision. He drops the extraction step and sends the base64-encoded deck to the Claude API as a document block:

```python
content = [
    {"type": "document",
     "source": {"type": "base64", "media_type": "application/pdf", "data": base64_string}},
    {"type": "text", "text": "What was y/y revenue growth for fiscal year 2023?"},
]
```

The Claude Cookbook recipe of March 3, 2024 stated a limit of 100 pages across all documents in one request.